An engineer overseeing a library migration is setting up many agents to repair compile errors in parallel, and he assumes each one should be able to compile its own changes. Anthropic's Claude Code Migration Kit takes the opposite approach in its survey build prompt, `05-survey-build.md`. The survey build is a single build over the whole codebase whose errors become a queue split by module.

The prompt tells Claude to fan out fixers, the agents that write repairs, one group per module slice, with **no compiler access**. Each fixer writes its patches from the error text and the source code alone. Rebuilding belongs elsewhere: the daemon that owns the build is the only process that reruns it, once per round. For his setup, that means giving fixers the error messages and the files, and leaving the compiler out of their reach.